**Failed calls to the SDK thread helper**

The SDK thread helper for message threads (beta, header `message-threads-2026-08-12`) doesn't hold on to input from a call that fails before a response starts. An API error is one example of such a failure. The messages passed to that call are dropped, and the developer has to send them again. A stream that ends partway through a response is handled differently: there the helper keeps the finished blocks and any text that arrived.